**Flashcards: interleaved thinking on Claude Platform on AWS and Google Cloud (Anthropic managed)**

Interleaved thinking is Claude's reasoning between tool calls, after a result arrives.

**Front:** Which APIs offer it on Claude Platform on AWS?
**Back:** The Messages API and Managed Agents.

**Front:** Name the available models there.
**Back:** Claude Fable 5, 5.1 and 5.2; Opus 4.6, 4.7, 4.8, 5, 5.5 and 5.6; Sonnet 4.6, 5, 5.5 and 5.6; and Haiku 5.5. For these four families the list equals the Claude API's.

**Front:** Can a Mythos model interleave on Claude Platform on AWS?
**Back:** No Mythos model is listed for the feature on that platform.

**Front:** How do Claude Opus 4.5 and Claude Haiku 4.5 appear on Claude Platform on AWS?
**Back:** Only as a Messages API beta, and only with extended thinking, which is deprecated.

**Front:** A Managed Agents project uses Claude Mythos 5.2. Does Claude Models on Google Cloud (Anthropic managed) list it?
**Back:** Yes, along with Mythos 5.1 and Mythos 5, in Managed Agents and in the Messages API.

**Front:** What separates that Google Cloud list from the Claude API's?
**Back:** A single omission, Claude Mythos Preview. The remaining models and both APIs match.

**Front:** What is the feature's data-handling status?
**Back:** Eligible for HIPAA readiness and eligible for zero data retention, with `/v1/messages` as the applicable endpoint.

**Front:** Which of those two comes with a caveat?
**Back:** Zero data retention, where restrictions apply to Covered Models.